# Memo to new on-call engineers: before your first agent page

Our agents run on Claude Managed Agents (beta) through Claude Models on Google Cloud (Anthropic managed), so access is governed by Google Cloud IAM. Two habits from other systems will mislead you here. First, an IAM role is not limited to a single workspace: it applies to every workspace in the Google Cloud project. Second, revoking Google Cloud access leaves running sessions and scheduled deployments going.

When a page says that an agent is misbehaving, your first move is a `user.interrupt` event, sent by itself. The model response halts immediately, although a tool call that is already running can finish first. Whatever the agent did or sent before that point stays done.

If the agent is scheduled, pause its deployment as well, so that no new scheduled run starts.

Next, ask whether a key might be exposed. If so, rotate it at the service that issued it. Revoking Google Cloud access does not replace this step, and the session keeps running after a revocation.

Then check the session's status. Normally it goes `idle` after the interrupt. If it stays `running`, a workflow run may be keeping it there, because an interrupt ends no workflow run. Send a `user.message` asking the agent to stop its open runs. There can be tool calls to cancel first, so look up how to interrupt a session with runs open.

A running session cannot be archived or deleted, so wait for `idle`. At that point, archive the session, which keeps its history and blocks new events. Deletion is permanent and removes the record, events and sandbox, so leave it until nobody needs the history.